**Adding a Grafana datasource and testing its connection**

Testing whether a Grafana datasource connects is the job of `GET /api/datasources/uid/{uid}/health`. Adding a datasource in the first place means sending a body whose shape depends on the datasource `type`. Besides `type`, that body includes `name`, `url`, `jsonData`, `secureJsonData` and `access`, the last set to `proxy` or `direct`. The request goes to `POST /api/datasources`, as the endpoint reference of the grafana-api skill in Anthropic's claude-tag-plugins repository describes.